# Code review: per-user telemetry in a TypeScript Claude Agent SDK service

The change under review tags OpenTelemetry data from the Claude Agent SDK with the end user and tenant of each web request. The `request` variable is the web framework's incoming request object.

```typescript
const options = {
  env: {
    // ... exporter configuration ...
    OTEL_RESOURCE_ATTRIBUTES: `enduser.id=${request.userId},tenant.id=${request.tenantId}`,
  },
};
```

**Comment 1: encode the IDs.** Setting `OTEL_RESOURCE_ATTRIBUTES` on each `query()` call is the right way to make tool calls and MCP activity attributable to end users. However, commas, spaces, and equals signs are reserved in that variable. Wrap each value in `encodeURIComponent` so it is percent-encoded before it goes into the string.

**Comment 2: spread the environment.** In TypeScript, `options.env` replaces the inherited environment entirely. Add `...process.env` to the object.

**Comment 3: plugin and skill names.** The author wants the dashboards not to show which third-party plugins and skills the agent used. Setting `OTEL_LOG_TOOL_DETAILS=0` hides third-party names in the `plugin.name` and `skill.name` attributes.

The revised code:

```typescript
const options = {
  env: {
    ...process.env,
    // ... exporter configuration ...
    OTEL_RESOURCE_ATTRIBUTES: `enduser.id=${encodeURIComponent(request.userId)},tenant.id=${encodeURIComponent(request.tenantId)}`,
    OTEL_LOG_TOOL_DETAILS: "0",
  },
};
```

**Comment 4: fix the saved searches.** The backend queries added with this change look for a record named `tool_decision`. Audit events are exported as log records with a `claude_code.` prefix, so the name to match is `claude_code.tool_decision`. The same prefix applies to `tool_result`, `mcp_server_connection`, and `permission_mode_changed`.